**Database backups for the Claude apps gateway**

Regular backups of the Claude apps gateway's PostgreSQL database protect spend limits. The gateway keeps its spend counters in the `spend` table and its configured caps and pooled budgets in `spend_limits`, so losing the database means losing spend tracking and the caps together. Any operator who uses spend limits should back the database up regularly.